**Chatty scripts produced heaps of output, then the turn stopped. Nothing is moving, though the status isn't idle. What should I do?**

Send a message or an interrupt. In Claude Managed Agents with async tools (beta), after a stop other than the budget, the server can still pause scripts because the agent has a lot of unread output. Unless a call waits on you, the primary thread then remains `running` until you send one of those. After a few hours with neither, you get a `session.error` event and an idle with `retries_exhausted`.

The server ends the paused scripts instead on a subagent's thread. It also ends them on the primary thread after the stop at which a message ends scripts, an `exhausted` error from outside a model request.